A multimodel pairing on the Claude Platform, such as an advisor or orchestrator design, combines two Claude models on one workload. It is worth building only when it beats the single model's entire curve of score against spend. Two baselines belong in the evaluation, both run on your own workload: the same model at lower effort, and the next model down running alone.